Callum's report on GitHub links shows an unexpected company name. He assumed the column held the name of his own Claude organization, but it lists a GitHub account name, and some rows are empty.

He is reading the Compliance API activity feed, `GET /v1/compliance/activities`, and the field means something else. In the `claude_github_integration_created` activity (an integration was enabled), `organization_name` is the name of the GitHub organization the integration is connected to, and `repository_name` is the name of the GitHub repository. In `claude_github_integration_deleted` (an integration was disabled), the same two fields name the GitHub organization and repository it was connected to.

Both are given only when known, so they are optional and can be null. Callum should relabel the column "GitHub organization", display "unknown" for empty rows, and rely on `integration_id` to identify the integration.